**Q: Is `cma-server` some kind of install ID that got assigned to us? And who ends up seeing it?**

It isn't an install ID. `cma-server` is the default label that a self-hosted Claude Managed Agents server places in `metadata.user_id` in the body of model calls. Every server uses that same string, so the label itself identifies neither your deployment nor your users nor your sessions.

If you would prefer an identifier of your own, set `inference.metadata.user_id`. Your value replaces the label on any call where the server sends the field: the Claude API, Microsoft Foundry, and gateways that accept Claude API requests.

As for who sees it, the first hop may not be the last. When a model gateway or proxy passes the call on to another provider, `metadata.user_id` can go along with it.